**When an MCP feature's deprecation period is over, does someone have to write another proposal to actually delete it from the spec?**

No. Under SEP-2596, the Model Context Protocol's Specification Feature Lifecycle and Deprecation Policy (a Final Process SEP created 2026-04-17), removing a Deprecated feature needs no SEP of its own. The formal proposal happens earlier, when the deprecation SEP settles the decision to retire the feature and its migration path.

Once the minimum deprecation window has elapsed, meaning the period of at least twelve months that the feature must stay Deprecated, the Core Maintainers carry out the removal at their discretion. They do so during release preparation and under the project's governance decision process. A new SEP is reserved for changes to the committed outcome, such as a longer or shorter timeline.